**`with_response()` or middleware: which should I reach for to see HTTP status codes from Claude in Rust?**

Choose by scope. The Anthropic Rust SDK (in beta) exposes the status both ways.

For a single call, add `with_response()`. It returns the status, the headers and the body:

```rust
let response = client.messages().create(params).with_response().await?;
println!("{} {:?}", response.status(), response.headers());
println!("{}", response.into_body().text());
```

For each request the client makes, use middleware, which is your own code run around every request. Build it with `middleware::from_fn()`, read `response.status()` inside it, and set it on the client builder:

```rust
let log = middleware::from_fn(async |request, next| {
    let response = next.run(request).await?;
    println!("{}", response.status());
    Ok(response)
});
let client = ClientBuilder::from_env().middleware(log).build()?;
```

The first approach touches only the call you change, while the second is configured once on the client.